Two answers appeared in the terminal although Emeka had typed one command. He maintains a school-bus routing tool and wondered whether the sample Claude script had run his review twice.

It had not. Anthropic's orchestration mode example, written in Python for the Claude API, runs two different turns on one agent inside its `if __name__ == "__main__":` block:

```python
agent = ModeAgent(MODEL)
print(agent.turn(task))
agent.set_mode(False)
print(agent.turn("Briefly summarize what you found above, no fan-out needed."))
```

`ModeAgent` is the example's agent loop, and `MODEL` is `"claude-opus-5-6"`. The first turn runs with the mode on, meaning substantive work goes to parallel subagents by default. `set_mode(False)` then switches the mode off, and the notice is delivered with the next user turn as a mid-conversation system message, a feature limited to supported models and platforms. The second printed answer is the summary of the earlier findings. The script's bash tool is unsandboxed.